**Updating a `key` handler for the computer use toolset**

The `key` handler is the application code that presses keys when Claude calls the `key` member of its computer use tool. One written for `computer_20251124` or `computer_20250124` needs a change before it serves `computer_toolset_20260801`, where the member accepts an optional `repeat` count. Valid counts run from 1 to 100. A handler that skips fields it doesn't recognize would perform a single press regardless of the count, so it must read `repeat` and honor it.